The Run Deployment Now endpoint of the Claude API (beta) can be called from curl with a POST that has no body:

```bash
curl https://api.anthropic.com/v1/deployments/$DEPLOYMENT_ID/run \
    -X POST \
    -H 'Content-Length: 0' \
    -H 'anthropic-version: 2026-10-21' \
    -H 'anthropic-beta: managed-agents-2026-04-01' \
    -H "Authorization: Bearer $ANTHROPIC_API_KEY"
```

`$DEPLOYMENT_ID` holds the deployment's unique identifier. The API key travels as a bearer token in the `Authorization` header, and `Content-Length: 0` matches the empty body.